**Auto mode and content-carrying links (Claude Code v2.1.261 and later)**

In Claude Code's auto mode, a classifier model reviews actions instead of prompting you. From v2.1.261 its default blocks include posting or writing a link to a public paste, diagram, or data-sharing service when the URL itself carries the content being shared. The rule applies in messages, PR or issue text, documents, and any other place where the link will be opened or fetched. It has one exception: if you named that service, the block does not apply.